**Why a telemetry destination appears for a workspace it never names**

A telemetry destination can turn up in a filtered Claude API listing even though the requested workspace is not written anywhere in it. That happens when its `workspaces.type` is `all`, or when it has an `exclude` list that leaves the workspace out. The third route is explicit: the workspace is on the destination's `include` list. Any of the three counts as covering one of the organization's workspaces, which is the test that `workspace_ids[]` applies on List Telemetry Destinations (`GET /v1/organizations/telemetry_destinations`).